Whenever a build breaks, a QA engineer pastes the same debugging instructions into a new script. She would like to save the model, instructions and tools under one name.

In Claude Managed Agents, that saved configuration is an agent: a reusable config of model, system prompt and tools. The Anthropic Python SDK creates one with `client.beta.agents.create`:

```python
from anthropic import Anthropic

client = Anthropic()
agent = client.beta.agents.create(
    name="build-fixer",
    model="claude-sonnet-5-5",
    system="You are a debugging agent. Run the tests, read the failures, fix the code, repeat until green.",
    tools=[
        {
            "type": "agent_toolset_20260401",
            "default_config": {
                "enabled": True,
                "permission_policy": {"type": "always_allow"},
            },
        }
    ],
)
```

`claude-sonnet-5-5` is the default model in the Claude Cookbook tutorial published on April 8, 2026. `agent_toolset_20260401` is the built-in toolset, and `always_allow` lets its tools run without confirmation. The call also accepts an optional `metadata` dict. She can reuse the resulting agent across many sessions, each of which is one self-contained run.